An `mcp_tool_use` block is a content block in a Claude API beta Messages response (`POST /v1/messages`) that concerns an MCP (Model Context Protocol) tool. Besides its `type`, it has four fields: `id`, a string; `input`, a map; `name`, the name of the MCP tool; and `server_name`, a string.

```json
{
  "type": "mcp_tool_use",
  "id": "<block id>",
  "input": {"query": "open tickets"},
  "name": "search",
  "server_name": "my-server"
}
```